Days instead of months was the reported time for finishing a literature review with the help of Claude-powered agents built by the nonprofit FutureHouse. Drug discovery teams were also said to have gained efficiency in spotting promising candidates. Both claims come from the customer case study that Anthropic published about FutureHouse.